Repository errors in a Managed Agents session gained their own error types among the session errors in the Anthropic Go SDK on 2026-09-30. Refusals were covered on the same date: session idle events received a refusal stop reason and a `stop_details` field. Release 1.77.0 delivered both changes.